**Q: Which Claude Code release brought in Opus 5.5, and what did it cost?**

Claude Code 2.1.280 added Claude Opus 5.5 and made it the default Opus model. Its model ID is `claude-opus-5-5`, and it has a 1M context window. Anthropic's changelog listed the pricing as $4/$20 per Mtok (million tokens), with cache reads at $0.20/Mtok. That cache-read figure belongs to Opus 5.5. The price of a cache read differs by model, so the number shouldn't be applied to other models. The default later moved on: Claude Code 2.1.354 made Claude Opus 5.6 the default Opus model on most plans and providers.